`ce-project-tags-2026-10-09` is the beta header for the project tag endpoints on Claude Platform. These endpoints work with the tags on claude.ai projects, and each request identifies a project by its project ID and is made with an Admin API key. The feature's status is beta, and this header value is the one that belongs to it.